# How to get a chart from Claude Tag with nothing connected

Claude Tag, which is Claude working in Slack channels, is useful before an admin has connected any external system. Every session starts from the same baseline: it reads its own thread and the channel's history, pinned items included; it searches the workspace's content; and it writes and runs code inside its sandbox.

1. **Post the data.** Share a CSV file in the channel.
2. **Ask for the result.** Write, for example, `@Claude chart weekly signups from this CSV`.
3. **Let the sandbox do the work.** Each session runs in an ephemeral sandbox, a real working environment where Claude can read documents, run code, build charts and open pull requests. The engine inside is the one behind Claude Code on the web, so what comes back is an actual chart and not a description of one.
4. **Ask for changes in the same thread.** After the result is posted, a quiet period follows in which the sandbox is released. The thread stays in place, and a new reply such as "break it down by region" rebuilds the sandbox and runs the loop again.
5. **Use a new thread for unrelated work.** A second thread in the channel is a second session with a separate, isolated sandbox. The two don't share state directly, so a revision of the signups chart belongs in the original thread.

The same steps produce a doc from a long discussion: tag `@Claude` in the thread and ask for a write-up, again with nothing wired up.